Where in the conversation should the reminder go? A developer of a warehouse-robot simulation tool has a sentence asking Claude Fable 5.1 to request independent files together, and he has been sending it only once, at the start of the session.

The sentence belongs at the end of the current request, on every pass through the loop. Each time he returns tool results, he appends it directly after the user message holding those results, as a turn-scoped system message: a `role: "system"` entry that the Claude API clears when a later user message arrives. In Python:

```python
BATCH_NUDGE = (
    "First privately list what you need next; then request every item "
    "that doesn't depend on another's result in this one response."
)
messages.append({"role": "user", "content": tool_results})
messages.append(
    {"role": "system", "content": BATCH_NUDGE, "clear_at": "next_user_message"}
)
```

This placement is a beta feature and needs the header `mid-conversation-system-clear-at-2026-08-21`.